The Zoom Plugin's Phone troubleshooting guide gives four checks for a Zoom Phone call handling API patch that fails. The `extensionId` target type must be correct. The payload subsetting must match the endpoint context. Phone numbers must be in E.164 format where that is required. Enum and action values must be valid for the current API version. The Zoom Plugin is a partner-built Claude plugin for planning, building and debugging Zoom integrations.